Helen has a review with a longtime client tomorrow morning and a first sit-down with a prospect in the afternoon. What she knows about each of them lives in several systems, and she has little time to read through all of it. She wants something short that she can act on in the room.

The Wealthbox plugin for Claude, a set of advisor workflows for Wealthbox CRM, includes the `prepare-client-meeting` skill. It creates a concise, decision-ready briefing for an upcoming meeting, and it applies to client meetings and prospect meetings alike, so it fits both of Helen's appointments. The skill produces the briefing by synthesizing the complete client relationship across connected systems. What those connected systems hold is drawn together into the briefing, which spares her from assembling it piece by piece.